Gardeners ask a seed catalog's chatbot about planting dates all day, and each request starts with the same 200,000-token catalog served from the prompt cache. The owner wonders whether moving from Claude Fable 5 to Claude Fable 5.1 would change the bill.

On September 1, 2026, Claude Fable 5.1 and Claude Mythos 5.1 launched at Claude Fable 5's price of $10 / $50 USD per MTok (million tokens), and cache writes were unchanged. Prompt cache reads, the tokens reused from the cache, were cut to $0.25 USD per million tokens, which is 0.025x the base input price. At that rate, 100 cached reads of the catalog add up to 20 million tokens and cost $5.

The $0.25 figure belongs to these two models. The price of a cache read differs by model, so an estimate for another model needs that model's own rate.